**`BetaComplianceReviewNotice`**

`BetaComplianceReviewNotice` is the object that represents a compliance review notice in the beta Compliance part of the Claude API. A notice is a message from Anthropic to an organization. Its subject is either the organization's review cases or the organization as a whole. Examples include a request to respond by a date, a warning, and a question. The Get Review Notice endpoint, `GET /v1/compliance/review/notices/{notice_id}`, returns one of these objects.